# How to install `ant` and send a first message

`ant` is the official command-line interface (CLI) for the Claude Platform. It brings the Claude API to the terminal, where you can send messages, manage agents and sessions, upload files, and write scripts against any API endpoint.

**1. Install it.** With Homebrew, one command is enough:

```sh
brew install anthropics/tap/ant
```

If you have Go 1.22 or later, you can install it with the Go toolchain instead:

```sh
go install 'github.com/anthropics/anthropic-cli/v2/cmd/ant@latest'
```

**2. Authenticate.** There are two basic routes. The first is to log in with your Claude Console account:

```sh
ant auth login
```

The second is to put an API key from the Claude Console in the `ANTHROPIC_API_KEY` environment variable.

**3. Send a message.** The `messages create` command below sets a token limit, one user message and a model:

```sh
ant messages create \
  --max-tokens 1024 \
  --message '{role: user, content: "Hello, Claude"}' \
  --model claude-opus-5-6
```

Look at the value of `--message`: the keys `role` and `content` have no quotation marks around them, which strict JSON would require. The command is still valid, because structured flags in `ant` accept relaxed JSON or YAML. When you write an object on the command line, you can leave its keys unquoted.